**I'm new to Anthropic's math-proof plugin and see two commands. Which should I start with, and what does the solo one do differently?**

Start with `/math-proof:solo`. It is the lighter of the two skills in the math-proof plugin for Claude Code, and the plugin's README recommends trying it before `/math-proof:siege`. With `solo`, Claude works the problem itself, inside your own session, as one long turn. The skill instructs Claude to record its plan, and then each intermediate result, in a notes file before it reasons any further. The reason is the output limit: if a response gets cut off there, nothing that was already written to the notes file is lost.